Pensive, when brought in as the official AI Teaching Assistant for a course, lets instructors provide three benefits to students. The first is an interactive experience for solving past exams and assignments with an AI tutor available 24/7. The second is lecture note support, with cited answers from course materials. The third is real-time assistance during classroom discussion sections. Anthropic's case study describes the platform as powered by Claude.